# Team policy: admitting a host to `allowed_hosts`

This sample policy governs cloud environments with `limited` networking on Claude Managed Agents (beta). `allowed_hosts` (Java, PHP: `allowedHosts`; C#, Go: `AllowedHosts`) is the list of hosts that code in the sandbox can reach.

**Premise.** An environment grants access per host and does not distinguish operations. An entry added for downloads also permits uploads, such as `git push` or publishing a package. A prompt injection could use any reachable host to copy files out of the sandbox. The sandbox can also use whatever credential a command supplies, including one that somebody concealed in text the agent reads.

**Rule 1: ownership or trust.** A host qualifies only if we operate it or trust it.

**Rule 2: no open publishing surfaces.** Avoid `*.` wildcards, and avoid shared-hosting domains on which anyone can publish content.

**Rule 3: registries one at a time.** When an agent installs packages during a run, list only the registry hosts that it needs. Do not turn on `allow_package_managers` for that purpose.

**Rule 4: MCP servers go on the list.** `allow_mcp_servers` stays at its default, off. Each MCP server that we operate or trust is admitted by adding its host. Managed Agents makes MCP connections from Anthropic's servers, yet the listed host also becomes reachable by sandbox code, so rules 1 and 2 apply to it in full.

**Rule 5: pair the list with a `bash` policy.** If the agent keeps the `bash` tool, the reviewer confirms that its permission policy, `permission_policy`, has been set deliberately.